**Supplying a dynamically generated JWT to an MCP server**

A Claude Code plugin whose Model Context Protocol (MCP) server expects a JWT can produce one dynamically with a headers helper, a script whose JSON output supplies the headers. The token comes from a library or an API call, and the script prints it as a Bearer value:

```bash
JWT=$(generate-jwt-token)

echo "{\"Authorization\": \"Bearer $JWT\"}"
```

The configuration connects to the script with this line:

```json
"headersHelper": "${CLAUDE_PLUGIN_ROOT}/scripts/generate-jwt.sh"
```

In the plugin-dev MCP authentication reference, the example script is called `generate-jwt.sh`.